**Worked example: compacting a long coding session on Claude Opus 5.5**

A developer runs a coding agent on the Claude API with `claude-opus-5-5`. Claude Opus 5.5, released on September 22, 2026, targets long-running agentic coding and knowledge work. It offers a 1M token context window, up to 128k output tokens and always-on adaptive thinking, priced at $4 / $20 USD per MTok against $5 / $25 USD for Claude Opus 5.

After 60 messages, the developer decides to replace the early history with a summary. On-demand compaction, a Messages API beta on the Claude API, does this.

1. The developer sends messages 1 through 50 with the `compact-2026-09-04` beta header and the top-level `compaction` parameter. This request can run in the background.
2. The API returns a signed `compaction` block, which is a summary of those 50 messages.
3. The next request begins with that block and omits messages 1 through 50. Messages 51 through 60 follow it word for word.

The moment and the cut point were the developer's choice. On models with preserved thinking, thinking in turns kept this way can stay valid.

A separate beta helps find edits elsewhere in the agent's code. Under the `thinking-binding-controls-2026-08-01` header, `input_transformations` may list an entry of type `thinking_mismatch_allowed`. Such an entry names a thinking block that did not pass the prefix check but went to the model unaltered, since the API wasn't enforcing the check for that request. The developer logs these entries, traces any changes to `system`, `tools`, or earlier messages, and only afterward enforces the check through `prefix_mismatch_behavior`.